**When Claude calls connector tools without asking again**

Connector tools can be invoked automatically, with no further approval, while Claude conducts a deep investigation across hundreds of internal and external sources. Three precautions apply for people who have custom connectors to remote MCP servers. Turn off tools capable of write actions in outside applications. Read the approval request closely and note which tools it covers. Consider the effect that a high volume of requests could have on the connectors. The Claude feature that works this way is Research.